A couple applying to adopt learns that AI will help write up their interview, and they worry that software will decide whether they are fit to be parents. If their agency uses Binti, a child welfare platform with Claude-powered features, the company's CEO has addressed this directly.

Felicia Curcuru, Binti's co-founder and CEO, said in Anthropic's case study: "The AI accurately captures what families say and places it in the right form fields, but it never makes judgments about whether a family is suitable. Its purpose is to support social workers with more accessible information and less administrative burden—not to make decisions on their behalf."

By her account, the AI in Binti's product has a limited job. It takes down what the couple says and puts it in the correct fields, while decisions remain with the social workers.